**Forum reply: "Can I use the fallback middleware with my Bedrock client?"**

> Our PHP app calls Claude through `MantleClient`. I'd like refused requests retried on a second model. Is `RefusalFallbackMiddleware` the right tool?

Not with that client. `RefusalFallbackMiddleware`, in `Anthropic\Lib\Middleware`, is the Anthropic PHP SDK's client-side replacement for the Claude API's server-side `fallbacks` parameter, intended for providers that lack server-side support. What it retries, though, is `->beta->messages` calls. Through at least SDK 1.22.0, `MantleClient` (Amazon Bedrock) has no `->beta`, and neither does `Foundry\Client` (Microsoft Foundry). On those two clients the retry is yours to write.

A refusal arrives as a message whose `stopReason` equals `'refusal'`, so that comparison is your trigger. In this sketch `$fallbackModel` holds the Bedrock ID of your second model, `anthropic.` prefix included:

```php
use Anthropic\Bedrock\MantleClient;

$client = new MantleClient(awsRegion: 'us-east-1');
$messages = [['role' => 'user', 'content' => $prompt]];

try {
    $message = $client->messages->create(
        model: 'anthropic.claude-opus-5-5',
        maxTokens: 16000,
        messages: $messages,
    );
    if ($message->stopReason === 'refusal') {
        if ($message->stopDetails !== null) {
            echo "Refused: " . $message->stopDetails->explanation . "\n";
        }
        $message = $client->messages->create(
            model: $fallbackModel,
            maxTokens: 16000,
            messages: $messages,
        );
    }
} catch (\Anthropic\Core\Exceptions\APIStatusException $e) {
    echo $e->type?->value;
}
```

Keep the null check on `stopDetails` before you touch its fields. In the `catch` block, `$e->type?->value` yields the error-type string: the nullsafe `?->` sits after `type`, and `value` gives the text.

One availability note: Claude Opus 5.6, Claude Sonnet 5.6, Claude Fable 5.2 and Claude Mythos 5.2 aren't on `MantleClient`, which is why the sketch starts from Claude Opus 5.5.